A trainee in his first month at an advisory practice expected to sit across from clients most of the day. He is surprised at how rarely that happens and wonders whether his firm is unusual. A figure that Anthropic cited when announcing Claude for Financial Advisors suggests that it is not. According to Kitces research, a typical advisory practice spends only a sixth of its time in client meetings. The rest goes to the work around those meetings: piecing together information across systems to prepare, plan and document what was discussed. Anthropic used the Kitces finding to show that time is scarce among financial advisors. Claude for Financial Advisors, a suite of connectors and workflow skills, is designed to help with those research, prep and documentation tasks.